A reading specialist receives a finished tiered plan and worries that the supports were chosen without knowing her students. All she has is a page of scribbled notes about where they stalled last week.

The ELA reference of Anthropic's `k12-lesson-differentiation` skill tells Claude to prompt the teacher for formative data after generating the tiered plan, using this wording:

> *"Do you have any reading data — ORF scores, running records, a phonics screener, or writing samples — that could help me target the right scaffolds? Even informal notes on where students got stuck would help."*

ORF stands for oral reading fluency. Her notes count, since the purpose is to target the right scaffolds. Claude is also told to adjust the prompt by grade band, asking K–5 teachers for ORF scores, running records or phonics screener results, and 6–12 teachers for exit ticket results or writing samples.